**Q: We have several storefronts plus social accounts. I figured Richpanel needs a separate inbox per store. Correct?**

Not according to Richpanel. Its Claude marketplace listing says customers use the helpdesk for multi-brand and multi-store support from one inbox, so several storefronts are handled in the same place. Social channels appear among the uses too: Richpanel says customers manage social media comments and DMs (direct messages) with it. The company also lists QA, meaning quality assurance review, on 100% of conversations. These sit alongside order-related uses such as order tracking, returns, subscription changes and order edits.